`localhost` is one of several local or non-registrable names that Claude Managed Agents rejects in `allowed_domains` and `blocked_domains`, the domain lists for `web_search` and `web_fetch`. The others are single-label names such as `intranet`, bare top-level domains and registry suffixes such as `com` and `co.uk`, and any host ending in `.localhost`, `.local`, `.internal`, `.localdomain` or `.invalid`. The rejection applies to block-lists as well as allow-lists and comes back as a 400 `invalid_request_error`.